**What model string do I pass for Claude Opus 4.6? Does it change between the Claude API, Google Cloud and Foundry?**

Use `claude-opus-4-6`. That one model ID identifies Claude Opus 4.6, a legacy model that is still active, on five platforms:

- Claude API
- Microsoft Foundry
- Claude Platform on AWS
- Claude Models on Google Cloud (Google managed)
- Claude Models on Google Cloud (Anthropic managed)

If your application targets any mix of those, a single configuration value covers the model name. The exception is Amazon Bedrock's `bedrock-runtime` endpoint, where the ID is `global.anthropic.claude-opus-4-6-v1`. Claude Platform on AWS is a separate platform from Amazon Bedrock and takes the plain `claude-opus-4-6` form.